**Q: In the Claude Agent SDK, if I resume a session, does the agent have to read all the files again? And how do I try another approach without wrecking the original?**

Resuming restores the full context from previous turns. That includes the files that were read, the analysis that was performed, and the actions that were taken, so the agent continues with that history in place.

To experiment, fork the session. A fork branches into a different approach and leaves the original session unmodified. Use resume to carry on the same line of work, and fork when you want to test an alternative while keeping the first session as it was.